**The Claude Office add-in's embedded WebView**

The Claude Office add-in runs in an embedded WebView that has no address bar and no built-in F12. As the debug command of Anthropic's claude-for-msft-365-install plugin explains, reaching the WebView's console, including JS errors, the network tab and the add-in's debug logs, requires attaching the host operating system's browser devtools. Each OS has its own recipe: Safari Web Inspector on macOS and Edge DevTools on Windows.